**Q: Embedding a meeting, customizing a meeting's interface, building custom video... these all sound alike to me. How does the Zoom plugin's example router tell them apart?**

The example `zoom-general` router in the Zoom plugin (Anthropic's knowledge-work-plugins repository) keeps three separate boolean signals, each set when one of its keywords appears in the lowercased query.

`meetingEmbed` fires on "meeting sdk", "embed meeting", "join meeting ui", "client view" or "component view". `meetingCustomUi` fires on phrases such as "custom meeting ui", "zoommtgembedded", "zoomapproot" or "component view". `customVideo` fires on "video sdk", "custom video", "attachvideo" or "peer-video-state-change".

The lists overlap in places. Because "component view" sits in both meeting lists, a query containing that phrase turns on `meetingEmbed` and `meetingCustomUi` together.